# Lookalike errors: two kinds of 503 and three kinds of 400

HTTP status alone doesn't identify an External Storage failure. External Storage is the Admin API's record of a customer-owned bucket in Enterprise Frontier Safeguards (beta), and its errors are told apart by whether `error.details.error_code` is present and what it holds.

**The 503 pair**

| `error_code` | What Anthropic couldn't do | Wait |
| --- | --- | --- |
| `authorization_check_unavailable` | Check its approval at that moment | The seconds in `Retry-After`, then the same request |
| None | Run its check of the bucket | A few minutes |

The coded 503 can come from registering, activating or attaching a bucket. When it comes from registering or activating, its message is about the organization's approval, as no workspace is involved yet. The uncoded 503 comes from activate on either cloud, and from attach for Amazon S3. Report it to the Anthropic account team if it keeps happening.

**Three of the 400s**

- **`storage_verification_failed`.** A check on the activate request failed, for Amazon S3 or Google Cloud Storage, and `error.details.failed_checks` lists the problems. An Amazon S3 entry is an object with `check`, `role` and `message`. Repair every one and activate again, except `already_registered`, which has a fix of its own.
- **`grant_required`.** Anthropic approves customer-owned storage for a whole organization or for chosen workspaces, and on attach this code means that the workspace falls outside the approval. As with `authorization_check_unavailable`, the request changes nothing.
- **No code, on activate.** Anthropic refused an identifying value. For Amazon S3 that is the AWS account ID, bucket name or region. For Google Cloud Storage it is the region, project number or bucket name. The `message` gives the remedy.